The first request from a graduate student's lab-inventory bot works, but the second, which carries the tool results, comes back rejected. To tidy the history, she had stripped a long signature string out of Claude's reasoning before sending the reply back. That edit causes the failure. When a Model Context Protocol (MCP) client returns Claude's assistant turn in a follow-up tool-use request, thinking blocks must go back unchanged, signature included, or the API rejects the request.

This matters with `claude-haiku-5-5`, the model in the MCP tutorial "Build an MCP client" (docs version 2026-07-28), because it thinks adaptively unless told otherwise. The tutorial's Ruby client passes both kinds of thinking block through intact while converting response blocks with the Anthropic Ruby SDK:

```ruby
when Anthropic::Models::ThinkingBlock
  { type: "thinking", thinking: block.thinking, signature: block.signature }
when Anthropic::Models::RedactedThinkingBlock
  { type: "redacted_thinking", data: block.data }
```